**Repeated approval prompts with a development gateway in Claude Code**

Seeing the security approval dialog after every sign-in is expected when Claude Code connects to a loopback development gateway over plain HTTP, because no approval is saved in that case. For other gateways, a user's approval of delivered settings is remembered, and three things prompt a new request: accepting a new certificate for that gateway, signing in to another gateway, or a change in the settings needing approval. This one-approval-per-gateway rule governs sessions that use a Claude apps gateway sign-in.